# Timeline of a Q2 2025 estimated tax scenario

These dates come from the fictional scenario that the tax-season-organizer skill in Anthropic's Small Business plugin uses to demonstrate a quarterly estimate. Sarah, a freelance graphic designer and sole proprietor, asks, "How much should I pay in estimated taxes for Q2?"

**January 1 through March 31, 2025.** Sarah's QuickBooks profit and loss report (P&L) covers this period. Gross income of USD 48,000 less operating expenses of USD 12,500 gives net ordinary income of USD 35,500, the starting point of the estimate. Multiplying by 4 turns it into USD 142,000 for the year. The example describes that step as a rough annualization and flags possible seasonality in her income.

**April 2025.** Sarah pays USD 2,000 for Q1. The payment comes to light because the example asks her, ahead of the calculation, "Have you made any estimated tax payments so far this year?" Her USD 2,000 is then deducted from the estimated annual liability of USD 49,097.

**April 24, 2025.** The estimated tax summary is prepared. This date appears in its heading beside the labels "For review by your accountant" and "Not tax advice". The document sets out net profit both year-to-date and annualized, the assumed business type, self-employment tax, an estimate of federal income tax, the total liability for the year, the quarterly payment, a safe harbor note on avoiding an underpayment penalty, and the assumptions behind the numbers.

**June 16, 2025.** The example names this as the due date for the Q2 2025 estimated payment, which for Sarah is about USD 15,700.